**Q: My company hosts its own GitLab. Can I pass a merge request to Claude Code's `/code-review --comment` as a plain number, the way I do with GitHub PRs?**

Not on a self-managed instance. Claude Code treats a bare number or a branch name as a merge request only when the checkout's origin is on `gitlab.com`. For your self-managed GitLab, pass the merge request's URL or a reference in the `!123` form:

```text
/code-review --comment !123
```

The URL and `!123` forms also work for projects on `gitlab.com`. Posting to a merge request requires Claude Code v2.1.257 or later and goes through GitLab's `glab` CLI. Without `glab` installed, Claude prints the findings in the terminal.